`expires_in_seconds` in the Claude Files API sets the point at which an uploaded file expires, and messages that reference the file fail after that point. It is not a guaranteed-deletion control. Before depending on expiry for data handling, read the File expiration topic at `https://platform.claude.com/docs/en/build-with-claude/files.md`, and don't treat an expired file as one that is guaranteed to be deleted.